Agent Skills on claude.ai run with network access that varies. A Skill, meaning a package of instructions and optional scripts that Claude loads when relevant, can end up at one of three levels there: full access, partial access or none. User or admin settings determine which level applies. A Skill written for claude.ai therefore cannot count on a connection being available for every person who runs it.